Six Google services (Gmail, Google Calendar, Google Docs, Google Drive, Google Sheets and Google Slides) can be limited so that only Claude accounts inside an Enterprise connect them with a verified-domain address. The same holds for Microsoft 365, Slack, Notion, Box, Atlassian, Asana, Linear, Airtable, Smartsheet, Canva, Figma, Miro, HubSpot, ZoomInfo and Tableau. Not every connection on these connectors is checked, because enforcement needs identity details from the service, and connections lacking them proceed. These are the connectors supported by Claude Enterprise's "Restrict verified-domain connectors to your enterprise" setting.